Claude Haiku 5.5 subagents, added with a short delegation prompt to Claude Opus 5.5 at `medium` effort, cut cost per attempt by 32% on an internal Anthropic coding benchmark run on Claude Managed Agents. The pass rate fell about 4 percentage points (95% interval 1.3 to 7.1). Mixing `low` and `medium` effort without subagents would give about the same at that cost, so lower effort is the first comparison to make on coding tasks.